Every Monday, Callum opens a spreadsheet of agent-generated bug candidates for his team's network daemon, checks each against the code, merges repeats and assigns a priority. The Claude Cookbook's vulnerability detection agent (Claude Agent SDK, Python, `claude-opus-4-7`) gives that job to a triage step, a fresh `query()` call that re-reads the source:

```python
TRIAGE_PROMPT = f"""\
Triage these findings against the source in this directory and the threat model
below. For each: verify it is real (cite the line), derive severity from
reachability across the trust boundaries in the threat model, and collapse
duplicates by root cause.

## Threat model
{threat_model}
## Raw findings
{findings_text}
"""
```

`findings_text` is the search step's output, and `threat_model` lists entry points, trust boundaries and threats. The call is `query(prompt=TRIAGE_PROMPT, options=triage_options)`, with options that set `allowed_tools=["Read", "Grep"]` and `disallowed_tools=["Bash"]`. Callum gets a verdict, cited lines and a severity for each finding.